**Flourish Financial in the Claude marketplace**

Flourish Financial is a listing in the Claude marketplace, found at claude.com/marketplace/plugins/flourish-financial. Its one-line summary reads: "Securely access and analyze Flourish client data from Claude." The connection between the two products is supplied by the Flourish MCP Server, the component that makes Flourish data and actions available to Claude as a set of named tools. The listing page carries an "Add to Claude" link.

Financial advisors are the intended users. According to the listing, the Flourish MCP Server lets them explore client data and draw insights from it directly within Claude. Three activities are named specifically: accessing client details, managing invitations and reviewing account information.

The listing also describes the kinds of work that the connection is meant to help with. It claims that linking Flourish with Claude can accelerate routine analysis, streamline preparation for client meetings and support recurring tasks. These benefits are the listing's own statements about the product.

On the protection of client data, the listing points to a single mechanism, permission-based access. In its words, "Permission-based access ensures that client information is protected while giving firms the power of AI-driven discovery." That sentence pairs two aims, keeping client information protected and letting firms use AI to discover things in their data, and it credits the permission model with allowing both at once.